Meaningful exit codes let an Agent Skill script signal which type of failure occurred. An exit code is the status value a program returns when it ends, and the script should use a distinct one for each failure type, such as not found, invalid arguments and auth failure. The codes should be documented in the script's `--help` output so the agent knows what each one means.